A multi-agent system, as Anthropic defines it in "Building multi-agent systems: When and how to use them" (January 23, 2026, covering Claude Platform and Claude Code), is an architecture in which multiple LLM instances run with separate conversation contexts and are coordinated through code. Each agent takes a distinct slice of the task. A subagent might research while an orchestrator plans, for example. Anthropic credits this split with three effects: it protects context, it enables parallel work, and it allows a degree of specialization that a single agent can't sustain.